A Transcript, in the Enterprise Frontier Safeguards (EFS) beta, is a copy of a prompt and its response that Anthropic writes to your customer-owned bucket in a form your team can read. Transcripts aren't limited to requests that result in a Safety Case (a record of identifiers and details such as status and policy categories). Requests that never lead to one might appear too, so plan who can read the bucket.